**A shell and file search for a sheet-music cataloguer**

An orchestra's librarian wants an agent that renames scanned parts, searches programme notes and runs a conversion script on the orchestra's own server. The Go developer helping her has begun sketching handlers for each of those actions.

Claude Managed Agents (beta, on the Claude API and Claude Platform on AWS) ships these implementations for self-hosted workers, so the handlers can be dropped. One function takes an `AgentToolContext`, the object that defines the working directory and path policy, and returns six standard tools: `bash`, `read`, `write`, `edit`, `glob` and `grep`.

The function's name depends on the SDK:

- Go: `agenttoolset.BetaAgentToolset20260401(env)`
- Python: `beta_agent_toolset_20260401(env)`
- TypeScript: `betaAgentToolset20260401(ctx)`

The context's path policy covers the five file tools. It leaves `bash` unconstrained.